Releasing the Zoom Windows Meeting SDK has to happen on failure paths as well as on a normal finish. In the example below, teardown runs if authentication cannot be started, if waiting for it fails, and again after the SDK has been used successfully:

```cpp
if (!AuthenticateSDK(jwt_token)) {
    Cleanup();  // Always cleanup on failure
    return 1;
}
if (!WaitForAuthentication()) {
    Cleanup();
    return 1;
}
// ... use SDK ...
Cleanup();  // Cleanup on success too
```

The teardown calls `DestroyAuthService(g_authService)` when that service exists, nulls the pointer, and finishes with `CleanUPSDK()`. This is the `Cleanup()` function from the Zoom plugin's authentication guide in `anthropics/knowledge-work-plugins`.